A fitness-app team's sync job retries failures after a fixed half-second pause. It burns through all of its attempts on this 503:

```text
The tags of one or more sessions can't be read right now. Try again after the number of seconds in the `Retry-After` header.
```

The Compliance API local session endpoints, which cover sessions run on users' machines, send this `overloaded_error` when the API cannot read a session's tags. The fix is exponential backoff in which each wait lasts at least the number of seconds in the `retry-after` response header. The `page` cursor stays unchanged between attempts. In Python:

```python
wait = max(backoff, int(resp.headers["retry-after"]))
time.sleep(wait)
backoff = min(backoff * 2, 60)
# resend with the same page value
```

If the error recurs across runs, the team should contact its Anthropic representative with the `request-id` response header.